A warehouse planner submitted her Claude plugin to the company library and keeps wondering who decides, whether she can push it through herself, and how she will hear back.

Her organization's **Publishing** setting is **Requires review**, one of the options an Owner can choose on Claude Team and Enterprise plans. Under that setting an Owner approves or denies the submitted plugin. She can't approve her own submission. The decision comes to her by email, and the plugin's own page also shows whether it is waiting, denied, or published.

People with approval rights have one exception. Someone who can approve what members publish can have their own plugin skip the review. The planner isn't in that position, so her plugin waits for an Owner.